When an admin integrates a service with @Claude, the agent that responds to an `@Claude` tag in a connected chat surface, the first thing to check is whether the admin UI offers a ready-made, one-click template for that service. If it does, the recommended route is to use it, which avoids hand-authoring the credential, network rule and (where applicable) MCP server entries. Such templates are called presets, and the recommendation to use one whenever it exists comes from the claude-tag-troubleshoot plugin's `config-guide` skill.